**`model.effort` on `anthropic_beta_agent`**

`model.effort` is an optional setting in the `anthropic_beta_agent` resource of the Anthropic Terraform provider that controls how hard Claude works on each inference call. The options are `low`, `medium`, `high`, `xhigh` and `max`, each written as a nested block. Omitting it when the agent is created resolves the per-model default. Omitting it on an update leaves the stored value unchanged, unless the model `id` changes.

```terraform
model = {
  id     = "claude-opus-5-5"
  effort = { high = {} }
}
```